**Platform reference: Fable and Mythos behavior that depends on where Claude is called**

A deployment that spans clouds cannot assume uniform behavior. These points vary by platform.

*Computer use on Claude Fable 5.2.* The earlier tool version `computer_20251124` returns a 400 everywhere except Amazon Bedrock. An agent that works on Bedrock can therefore fail on the Claude API with an unchanged tool definition. Use `computer_toolset_20260801`.

*Edited history on Claude Fable 5.1.* Under "preserved thinking", changing an earlier turn invalidates the thinking blocks, and a request with edited history might or might not get a 400. Enforcement scope is decided per model. On Bedrock and Vertex the 400 applies to accounts and projects whose first use of Claude there was on or after August 31, 2026, and older ones might or might not receive it. The opt-in controls, which are in beta, exist on the Claude API, Claude Platform on AWS, Bedrock and Vertex. Foundry is unconfirmed.

*Claude Mythos 5.1 (`claude-mythos-5-1`).* This model equals Claude Fable 5.1 in capabilities, limits, per-token pricing and API behavior, with one exception: its history-editing check is enforced by default on the Claude API, Vertex and Foundry. It is limited to verified organizations and is not offered on Claude Platform on AWS. For new work, choose `claude-mythos-5-2` if the organization has access and `claude-fable-5-2` if it does not.

*Claude Mythos 5.2 (`claude-mythos-5-2`).* Verified organizations can reach it through the Claude API and Claude Models on Google Cloud (Anthropic managed). It is not listed in the docs for Claude Platform on AWS, and any other platform should be confirmed on its docs page first. Its rate limit is one combined limit shared with Claude Mythos 5.1 and Claude Mythos 5.